**Q: If I call `compact_before_next_turn()` in the middle of a turn, will it throw away the tool calls Claude just asked for?**

It won't, because in the Anthropic Python SDK tool runner (`client.beta.messages.tool_runner()` with `betas=["compact-2026-09-04"]`) the method only schedules a compaction. The current turn completes first, tool calls included, and a turn that stopped with `pause_turn` is resumed and finished beforehand. Only then does the runner ask for a summary, swap its message history for the compaction response from the API, and continue.

Two edge cases follow the same logic. When the current turn turns out to be the final one, the runner compacts and then stops. When you call `runner.compact_before_next_turn()` before you start iterating, the compaction becomes the very first request sent.